# The canva-creator skill: from approved brief to finished campaign

Anthropic's small-business plugin, kept in the anthropics/knowledge-work-plugins repository on GitHub, includes a skill named canva-creator. Its job is to take a content brief that the business owner has already approved and carry the campaign through to the end. It builds the posting calendar, generates Canva designs for social posts, drafts captions and email copy, and stages the social sends in HubSpot. Every step needs the owner's explicit approval.

The skill describes itself as "the one-shot campaign executor": a finished brief goes in and a complete campaign comes out. It is meant for the moment when the owner hands over an approved brief or points at one, with words such as "run this brief" or "turn this brief into posts." Day-to-day posting without a brief belongs to a different skill, social-content-engine, which owns the standing calendar.

Work proceeds through five sequential stages that follow the brief, and owner approval gates each one:

```
brief → calendar → asset inventory → Canva designs → copy → HubSpot staging
```

Not all content travels the whole route in the same way, because the skill defines two paths. The Canva (social) path serves Instagram, Facebook, X/Twitter and LinkedIn, and for those channels it produces a Canva design, a caption and a scheduled HubSpot post. The text-only path serves email, whether newsletter, marketing or drip. It produces a subject, a preheader and a body, which are surfaced inline so that the owner can send them from their own tool.